# Worked example: a thesis changes after the pitch deck is built

Suppose a platform team has deployed the Pitch Agent managed-agent template from `managed-agent-cookbooks/pitch-agent` in Anthropic's anthropics/financial-services repository. This cookbook for `POST /v1/agents` draws on the same source as the `pitch-agent` Cowork plugin, and its job is to turn comps (comparable companies), precedents and an LBO (leveraged buyout) analysis into a branded pitch deck from start to finish.

**The first run.** The team starts the job with a steering event, the message that directs the agent, in this form:

```
Build pitch book: <target> / <acquirer>, thesis: <text>
```

Two of the template's leaf workers can reach the data. The `researcher`, equipped with `Read` and `Grep`, and the `modeler`, equipped with `Read` and sandboxed `Bash`, both have read-only access to the CapIQ and Daloopa connectors. The run leaves two files, made via `pptx-author` and `xlsx-author`: the deck at `./out/pitch-<target>.pptx` and the model at `./out/model.xlsx`.

**The change.** The bankers then revise the thesis, so the model has to be rebuilt. For this case the template's orchestrator emits a `handoff_request` addressed to `model-builder`.

**The routing.** The request is routed as a new steering event, and the team has two options for what does the routing. One is the repository's `scripts/orchestrate.py`. The other is the team's own workflow engine. A team building the second option can read `scripts/orchestrate.py` for the allowlist and payload-validation pattern used with such handoffs.